At every cut in a multi-segment UGC video, meaning a clip in user-generated content style, the viewer's gaze jumps to the spot where the following segment's first frame lands, and that frame is perceived as the new shot. For this reason the visual starting point of each segment is what counts. The claim belongs to the QuickDesign skill, which sets it out in its reference file `first-frame-not-camera-motion.md` in the anthropics/claude-plugins-community repository.